"No silent supplement" is a rule in the patent mapping step of the `/claim-chart` skill, part of Anthropic's litigation-legal plugin. Its wording is: "Thin documentation means `needs-evidence`, not extrapolation from similar products." Claude is therefore told to mark a poorly documented claim element `needs-evidence`, the label for cases in which the available material doesn't show whether the element is present.